A person on Anthropic's Free plan who opens one of the Claude apps can use Chat, since every plan includes it. Two other parts of the apps require a Pro, Max, Ultra, Team, or Enterprise plan. Those two are Claude Code and Claude Cowork, and neither one lists Free among its supported plans.